# Cheat sheet: prompt and display features added to Claude Code in early April 2026

**Mention a subagent with `@`.** Typing `@` in the Claude Code prompt brings up typeahead suggestions. Version 2.1.89 (April 1, 2026) added named subagents to those suggestions.

**Paste a shell command.** A typed `!` enters bash mode. In 2.1.89, pasting gained the same effect, on the condition that the prompt was empty. Pasting the following into an empty prompt entered bash mode:

```
!git status
```

**Pre-fill several lines from a link.** A deep link of the form `claude-cli://open?q=` carries a prompt in its query. Encoded newlines (`%0A`) used to be rejected, and version 2.1.91 (April 2, 2026) added support for multi-line prompts:

```
claude-cli://open?q=Read%20the%20failing%20test%0AExplain%20the%20cause
```

The `%0A` in this link splits the prompt into two lines, "Read the failing test" and "Explain the cause".

**Remove flicker.** Flicker-free rendering was an opt-in feature of 2.1.89. Setting `CLAUDE_CODE_NO_FLICKER=1` in the environment switched Claude Code to alt-screen rendering with virtualized scrollback.

**Take a lesson.** The `/powerup` command, new in 2.1.90 (April 1, 2026), taught Claude Code features through interactive lessons and animated demos.

| Need | Feature | Added in |
|---|---|---|
| Find a named subagent | `@` typeahead | 2.1.89 |
| Enter bash mode by pasting | `!command` into an empty prompt | 2.1.89 |
| Share a multi-line prompt | `%0A` in a deep link | 2.1.91 |
| Steadier display | `CLAUDE_CODE_NO_FLICKER=1` | 2.1.89 |
| Learn features | `/powerup` | 2.1.90 |